An overnight agent for a bike-share operator flags stations that need repair. Through the Claude API it asks for a station's fault log, reads it, then asks for recent ride counts. The developer wants the whole job at the half-price asynchronous rate.

That rate belongs to batch processing, but batch requests are single-shot: there is no tool loop in the middle of a batch, so the agent's back-and-forth cannot run there as written. A tool loop can sometimes be flattened into one batchable request by pre-fetching its inputs up front. Here, the operator's code would gather each station's fault log and ride counts first and place them in a single prompt.

Flattening changes how the model reasons, so the flattened version needs validating against the project's evaluation set before it replaces the loop.